To work on top of an open pull request or merge request in an isolated Claude Code session, have Claude Code pull that change's head commit from `origin` into its own worktree, which lands at `.claude/worktrees/pr-<number>`. Identify the change by a GitHub pull request URL, by a GitLab merge request URL, or by its number with `#` in front. Whichever form you use goes to the `--worktree` flag:

```bash
claude --worktree https://gitlab.com/group/repo/-/merge_requests/123
```